A Claude user who wants to query Sprouts.ai's database of business-to-business (B2B) prospects in everyday language can find a listing for that purpose in the Claude marketplace on claude.com. Its tagline reads "From query to qualified lead in seconds." The listing that provides this natural language access to the prospect database is named Sprouts Data Intelligence.